**Q: Direct Anthropic API connection, no gateway. Which Claude Code version do I need for the server to do auto mode's checks?**

It depends on the session type. With server-side classifier review, Claude Code asks the server to check auto mode actions within the session's model requests rather than sending its own classifier requests. On a direct connection to the Anthropic API, sessions ask as Anthropic rolls it out, with these minimums:

| Session type | Minimum Claude Code version |
| - | - |
| Interactive terminal on Pro, Max, Ultra, or Team | v2.1.271 |
| Interactive terminal on Enterprise plans or Claude API accounts | v2.1.278 |
| `-p` runs and VS Code extension sessions | v2.1.278 |
| Agent SDK and desktop app sessions | v2.1.281 |

Only the interactive terminal minimum varies by plan or account type.